**Searching for a quota that doesn't exist**

To reset a whole shift of accounts at a call center, a developer loops over members with a hard-coded two-second pause. Some calls still fail with 429, and he goes looking for the logout quota in order to tune the pause.

There is no such number to find. The Claude Enterprise Admin API's beta endpoint `POST /v1/organizations/users/{user_id}/sign_out` has no separate limit. A 429 means that the organization is over the rate limit shared by Admin API endpoints, so other Admin API calls from the organization count toward it as well.

The response's `retry-after` header says when to retry. The loop should read that header on a 429, wait accordingly, and resend for the same member. Resending is safe, since a sign-out with nothing left to end returns 200. Each request needs `write:members` and `anthropic-beta: admin-user-sign-out-2026-10-08`.